**`external_user_details` in a user profile response**

`external_user_details` is the object on a returned `BetaUserProfile` (the Claude API's beta record of an entity that a platform serves) that carries details as the platform states them. Anthropic does not verify these details. All seven fields are present, and each is `null` until the platform supplies a value. The legacy `user-profiles-2026-03-24` and `user-profiles-2026-08-18` beta headers omit the object.

```json
{
  "external_user_details": {
    "account_status": "active",
    "country": "US",
    "email_hash": null,
    "entity_type": "business",
    "name_hash": null,
    "onboarded_at": "2024-11-02T08:15:00Z",
    "reference_id": "user_12345"
  }
}
```